Hours of manual renewal prep for each account, customer context spread over five or six tools, and a manager who could attend only about two or three calls a week across six sales and customer success reps: these were the problems one B2B revenue team faced before it used Claude Code. According to Anthropic's case study, the team belongs to the video clipping company OpusClip, and the manager was Franz-Josef Schrepf, its Head of Enterprise Revenue and Partnerships.